The reuse decision in `/claude-api build-eval` follows the audit of an existing eval for a Claude application and has three outcomes. When both the audit and the app's owner trust the eval, it becomes the starting point and its grading is reused. When trust is partial, with sound inputs but unreliable grading, the inputs are kept and the grading is rebuilt. When the eval is not trusted, it is treated as one source of inputs among several.